Raw bytes have neither a file name nor a content type, and both can be supplied when uploading them to the Claude API from TypeScript. In the example, a `Buffer` gets the name `"file"` and the type `text/plain`; a `Uint8Array` such as `new Uint8Array([0, 1, 2])` works the same way. The Anthropic TypeScript SDK helper that packages the three pieces is `toFile`, from `@anthropic-ai/sdk`.

```typescript
import Anthropic, { toFile } from "@anthropic-ai/sdk";

const client = new Anthropic();
const file = await toFile(Buffer.from("my bytes"), "file", { type: "text/plain" });
await client.files.upload({ file });
```